**Q: I reopened yesterday's conversation in the Claude Code VS Code extension and my heart sank, because all the messages were blank. Then some text about plugins showed up. What do I need to do?**

Just wait. When you resume a past conversation, or one comes back after a window reload, its messages can stay blank while the Claude Code process for that conversation starts. After about a second, the empty space shows `Waiting for your plugins…` or `Starting Claude Code…`, which is the text you noticed.

The messages appear once the process is ready. If starting takes longer, they appear after 20 seconds.